A comparison of a business process before and after improvement, accompanied by specific recommendations, an estimate of their impact and a plan for implementing them, is the deliverable that Claude is told to produce when the `process-optimization` skill is in use. That skill, which analyzes existing processes and recommends improvements, is part of the Operations plugin that Anthropic publishes in anthropics/knowledge-work-plugins.